**Attaching a workspace key: Claude API versus Claude Platform on AWS**

*I manage Anthropic workspaces with Terraform on both the Claude API and Claude Platform on AWS. Do the steps for attaching my own encryption key differ?*

They do, mainly in how the key gets checked. In both cases, grant Anthropic access to the key first, and pick the steps by the platform in your Anthropic provider block.

On the Claude API, apply the `anthropic_external_key` resource by itself, then validate the key. After that, set `external_key_id` on the `anthropic_workspace`.

On Claude Platform on AWS, declare the `anthropic_external_key` resource and set `external_key_id` on an `anthropic_workspace`. There, the act of attaching checks the key.

On either platform the attachment is permanent, as a workspace's key can't be detached or replaced later.